**Q: How many skills come with the OpenAI Ads Optimizer plugin by Automations.app, and what do they cover?**

Nineteen. The Claude marketplace listing for OpenAI Ads Optimizer by Automations.app gives 19 skills for OpenAI ChatGPT Ads, covering eight areas: campaign planning, context hints, creative, budgets, conversion measurement, reporting, feeds and policy review. Among them are `ad-copy-variant-studio`, which drafts headline and description variants, `budget-pacing-scenario`, which builds hypothetical spend scenarios, and `attribution-reconciliation`, which explains differences between Ads Manager, analytics and CRM totals. The skills are independent and educational, and OpenAI is not affiliated with them and does not endorse them.